One key can go by two names on Claude Platform. When its creator picked nothing but Claude Compliance API scopes, such as `read:compliance_org_data`, it is called a Compliance Access Key. The broader type it belongs to is the Enterprise Admin API key, which carries whichever scopes were chosen at creation. Both names share a single prefix, so a secret of either description starts with `sk-ant-api01-`.